An operations engineer worries that a colleague will type "prduction" into the team's Claude Code deploy shortcut. She wants the typed value checked first.

The argument validation pattern in the command-development skill of the plugin-dev plugin handles this with inline bash, a shell command written after `!` in backticks inside a slash command:

```markdown
---
description: Deploy with validation
argument-hint: [environment]
---

Validate environment: !`echo "$1" | grep -E "^(dev|staging|prod)$" || echo "INVALID"`

If $1 is valid environment:
Deploy to $1
Otherwise:
Explain valid environments: dev, staging, prod
Show usage: /deploy [environment]
```

`$1` is the first argument. The `grep` expression matches only dev, staging or prod, and anything else produces `INVALID`. The rest of the prompt gives Claude two branches. With a valid value, the example command proceeds to deploy. Otherwise it explains the valid environments and shows the usage `/deploy [environment]`.